The `name` of a plugin's entry in `.claude-plugin/marketplace.json` is what Claude Code uses to look up git tags when it searches for an earlier compatible release. That search, available in Claude Code v2.1.323 or later, serves users whose Claude Code version is outside the newest release's `engines` range. The entry's name must therefore equal the `name` in `plugin.json`. For a plugin whose `plugin.json` names it `deploy-helper`, the entry looks like this:

```json
{ "name": "deploy-helper", "source": "./" }
```